**Porting a model lookup script from Python to TypeScript. Do the Claude model calls have different names, and must I write a paging loop?**

The names carry over and no paging loop is needed. For the Claude Models API, which returns live metadata such as a model's context window and feature support, the Anthropic TypeScript SDK uses the same method names as the Python SDK: `models.retrieve` to fetch one model and `models.list` to go through all of them. The TypeScript SDK also auto-paginates on iteration, so iterating the list result continues through the pages for you. These are the Python calls whose names you will reuse:

```python
client.models.retrieve("claude-opus-4-8")
client.models.list()
```